**Q: When did Anthropic's Prompt Generator come out, and what was it for?**

Anthropic's Prompt Generator tool was introduced on May 10, 2024. Its purpose was to help users create high-quality prompts tailored to specific tasks. Both the date and the purpose appear in an evaluation answer in the Claude Cookbook "Retrieval augmented generation" guide, published July 2, 2024.

In that evaluation, the reference answer also gave context about the Claude iOS app and the Claude Team plan. The judge model, Claude 3.5 Sonnet, considered those supplementary details and treated the introduction date and the tool's purpose of producing task-specific prompts as the core information.